One prompt template serves all of a school-lunch ordering vendor's district-specific projects, and it needs to tell the agent which folder holds the code. The projects have different names, so the folder differs on every run.

That comes from the default location in Claude Managed Agents: a `github_repository` resource is cloned to `/workspace/<repo-name>`. A repo at `https://github.com/owner/district-north` lands in `/workspace/district-north`. The optional `mount_path` field names another path, which lets every session use the same folder. A TypeScript `resources` entry:

```ts
{
  type: 'github_repository',
  url: 'https://github.com/owner/district-north',
  authorization_token: process.env.GITHUB_TOKEN,
  mount_path: '/workspace/project',
}
```

With this entry in each session, the template can always say `/workspace/project`. If `mount_path` is left out, the prompt has to use the `/workspace/<repo-name>` path of the specific repository.